Getting from one page of Security posture activities to the next, newer one in the Compliance API Activity Feed depends on `order=asc` and a value taken from the previous response. A scheduled run first calls `GET /v1/compliance/activities?{query}` with no cursor. It stores each activity in `page.data` whose `id` is absent from `stored_ids`, its set of IDs already saved. A false `page.has_more` ends the run. If more remains, the run sets `cursor = page.last_id` and sends that value back as `after_id`:

```text
GET /v1/compliance/activities?{query}&after_id={cursor}
```